**AccessDenied: trust policy or permissions policy?**

*Getting denials on the IAM role that Claude Tag uses. I keep widening the permissions policy and nothing changes. Am I editing the wrong thing?*

Possibly. See where CloudTrail records the denial. `AccessDenied` on the sign-in event (`AssumeRoleWithWebIdentity`) means the role's trust policy didn't accept Claude's identity token. In that case, check the `sub` condition, which matches the token's subject, and the condition-key prefix, which must be `identity.anthropic.com/agents:`.

If the sign-in succeeded and a later action was denied, AWS denied that action. Begin with the role's permissions policy. After that, review any bucket policy, permissions boundary, or service control policy.